Claude Opus 4.6 launched on February 5, 2026, described at the time as Anthropic's most intelligent model for complex agentic tasks and long-horizon work. One limitation affects how requests are built: Opus 4.6 does not support prefilling assistant messages, the technique of supplying the beginning of the assistant's reply yourself so that the model continues from it.